**Letting the AI decide whether to fetch information in MCP**

Some information on a Model Context Protocol (MCP) server is needed only in certain conversations, and the AI model should judge from the conversation whether to access it. Other work consists of dynamic operations. A resource, which is server data placed directly in the prompt, is the weaker fit for either need. For both, the better way to expose the capability to a model such as Claude is an MCP tool.